**Reference sheet: Claude Code 2.1.325 in Remote Control, VS Code and other hosts**

Claude Code runs in more places than a local terminal, and version 2.1.325 changed several of them.

**`claude remote-control` exit statuses**

| Status | When |
|---|---|
| 4 | The process stops by itself |
| 0 | A single-session run ends, as before |
| 69 | The process can't register |

Statuses 4 and 69 exist so that a service manager can start the process again.

**Switching sessions under Remote Control**

`/resume` and `/teleport` disconnect Remote Control first in two cases: the connected session has a share link, or Claude Code can't check whether it has one. The `/remote-control` command restores the connection.

**Desktop, IDE and SDK hosts**

The "Always allow" choice became narrower. These hosts offer a rule alone only when saving that rule would allow the command again. One consequence is that a scheduled task which relied on such a rule can now wait for the user.

**VS Code extension additions**

1. Prompt suggestions appear wherever the terminal shows them. Tab accepts the suggested next prompt, and `promptSuggestionEnabled: false` in Claude Code's settings.json switches them off.
2. A Console sign-in is available that creates no API key.
3. In SSH, WSL and container windows, a field accepts a pasted redirect URL during sign-in to an MCP (Model Context Protocol) server from the panel.